Switching a workspace from `anthropic_workspace` to `anthropic_beta_workspace` in the Anthropic Terraform provider is a change of resource type, so it has its own procedure. The Terraform Registry's reference page for `anthropic_beta_workspace` gives the steps. A `moved` block, which is the tool for changing a resource's address, doesn't work here because it can't alter types. If you try one, the plan halts with `Unable to Move Resource State`.